# Worked example: turning buyer sourcing into a skill at OffDeal

OffDeal, an AI-native investment bank, runs its deal work through Archie, a general-purpose agent built on the Claude Agent SDK. The firm does not hardcode each workflow. It builds modular capabilities that it calls "skills," which are self-contained instructions that Archie can combine and apply flexibly. Buyer sourcing, as told in Anthropic's case study, shows how one skill came together.

**The task.** Buyer sourcing means finding the right 300 to 400 potential acquirers for a company. The pool to search holds millions of companies and tens of thousands of private equity firms.

**The expert's method.** An experienced banker typically uses roughly 10 approaches. They range from checking past deal activity to scanning company websites for active acquisition mandates and current portfolio investments. The banker works across all of them simultaneously and lets findings from one approach refine another.

**The encoding.** OffDeal wrote that expertise into a buyer sourcing skill. With it, a long-running agent works autonomously for up to 4 hours. It researches buyers across all 10 methods, cross-references what it finds and recursively refines its search.

**The cost.** By the case study's figures, a team of analysts would traditionally need more than a week and upward of $12,000 to assemble the same list. The agent produces it for roughly $200 in compute.

**The reach.** The agent can programmatically sweep every permutation of sector, geography and acquisition history. For that reason, CEO Ori Eldarov said, "it surfaces buyers that a human team would be unlikely to find regardless of time or budget."